On his second day at a logistics startup, Kwame notices a commit on his pull request that he didn't write, plus a reply to a reviewer's comment. Nobody asked him first. He wonders whether something is misconfigured and how he could have known it was coming.

Nothing is wrong. His team uses PR Steward, a Claude agent for open GitHub pull requests that is in public beta on Team and Enterprise plans. While PR Steward watches a pull request, it pushes commits and replies to comments without asking first. The sign that it's watching is a label on the pull request:

```
claude-pr-steward-watching
```

Kwame can look for that label on any pull request to see whether the agent is active there. If he wants no more automatic commits on this one, he can remove the label or comment `@claude stop`.